Marcus, an IT administrator at a language-learning app, has been asked to give Claude access to the company's product analytics. He expected a single box for a key, but the setup screen asks him a question first.

In Claude Tag, selecting **Amplitude** in the **Add a connector** dialog shows two routes under **How Claude authenticates**:

- **Paste an API key** is selected to start. It uses a project API key and a secret key from Amplitude, and the pair can be limited to read requests.
- **Sign in to Amplitude as Claude** signs in as an Amplitude user and gives Claude Amplitude's MCP tools, which create and edit content as well as read it.

Marcus selects one route and clicks **Continue to Amplitude**, which opens the connect form for that route. With either route, Claude can use the connector in every channel where it's on.